**An allowed failed scan does not read as a failure in the Plugins API**

A Claude Enterprise plugin whose content scan failed, and whose failure was then allowed in claude.ai, is reported with the same verdict as a non-blocking finding: `warn`. A review job that looks only for `fail`, the verdict for findings that block use, will skip such plugins. Clean scans report `pass`, and scans without a verdict report `unknown`. All four appear in the Plugins API field `content_scan.assessment`, which stays `null` unless `content_scan.status` equals `completed`.